The Xweather API & Maps plugin, found in the Claude marketplace, is used for several practical tasks. It builds request URLs for the Xweather Weather API and also runs them. For maps, it generates static map images as well as tile URLs. It is also used to set up push data delivery.